**Who actually looks after the official way to put interactive UI into MCP? Is there a team for that?**

Yes, the MCP Apps Working Group does. MCP Apps is the official Model Context Protocol extension for interactive user interfaces over MCP, and this group defines it, evolves it, and maintains it. Its oversight takes in the extension specification, the SDK, the reference implementations, the security model, conformance work, and guidance. All of these serve one goal: an app should run safely and consistently across MCP hosts that are independent of one another. If you want to know how interactive interfaces are meant to work over MCP, this is the group that sets the standard.